# Review comments: a cost dashboard built on Claude for Government admin API keys

The plan under review proposes a dashboard of Claude spending. It would be fed by admin API keys, the read-only keys that let scripts read Claude for Government audit events or usage reports.

**Proposal: show each member's hourly cost with a name and email address.**
Approved. A key created in the organization admin portal with **Usage and cost reports** selected reads each member's usage and estimated cost by the hour through the Analytics API, including the member's name and email address. Label the figures as estimated.

**Proposal: list the prompts behind the most expensive hours.**
Not possible. Neither the Analytics API nor the Compliance API returns conversation content, files, or anything that users type into Claude.

**Proposal: use one organization's key for all three organizations in the tenant.**
Change needed. A key from the organization admin portal can't read other organizations. Use a tenant usage key to read usage and estimated cost across organizations in the tenant. If audit events for every organization are added later, those need a tenant-wide key for the Compliance API.

**Proposal: issue a separate organization key for each of 60 scheduled jobs.**
Change needed. One organization can hold at most 50 active keys, regardless of what they read. Revoked keys are excluded from that count.

**Proposal: retire the dashboard by turning off the Analytics API setting.**
Change needed. Turning off the **Analytics API**, **Compliance API**, or **Tenant usage keys** setting leaves keys unrevoked, and they work again once the setting is back on. Add a step that revokes the dashboard's keys.